Readable words and the encrypted full record of Claude's reasoning are kept apart in a Claude Messages API response. What a person can read might be a summary, as happens with `display: "summarized"`, or might be nothing at all, an outcome possible whichever `display` value was requested. The encrypted record is what counts for validity: a block with blank text still qualifies as long as it carries that record. In a thinking block, the readable part is the field named `thinking` and the encrypted part is the field named `signature`.